**Q: I pull adoption numbers from the Claude Enterprise Analytics API. Will my "top skills and connectors" report survive a switch to CMEK?**

It will change in three ways once the organization uses customer-managed encryption keys (CMEK):

1. Admin analytics for skills and connectors don't include usage in chat, including chat in the unified Claude experience, which combines chat and Cowork.
2. The names of custom connectors are hidden.
3. The names of custom skills and custom plugins are replaced with a placeholder.

A report that ranks your custom skills by name loses those labels, and its totals omit chat usage. Switching to the claude.ai analytics dashboard doesn't help, because the same changes apply there and through the Claude Enterprise Analytics API.